A `claude -p` run has no terminal where a person can answer, so Claude Code withholds its tools that need a user unless something else can receive the prompt. That receiver is called a permission host. You can supply one by passing an MCP tool with `--permission-prompt-tool`, or by providing a `canUseTool` callback in an Agent SDK app. Without a host, a non-interactive run isn't offered `ExitPlanMode` (plan approval) or `AskUserQuestion` (multiple-choice questions).